The **Federated agent access** page (`claude.ai/admin-settings/claude-tag/federated-cloud-access`) sits under **Claude Tag** in the admin settings sidebar. Its **Cloud roles** section is where Google Cloud identities are connected, so that Claude can call Google Cloud through workload identity federation. Only an organization Owner, or an admin with full Claude Tag management permission, can connect an identity. When a different person manages the Google Cloud project, that person can do the Google Cloud side using the values copied from Claude's admin settings.